**Q: We run Benchling plus a homegrown LIMS. If I hook them up to Claude Science, the agent only gets the same access as the scientist using it, correct?**

Correct. Claude Science connectors authenticate as the end user and respect entitlements at the project and folder level, so the agent only sees what the scientist already has access to.

Both of your systems can connect if they are exposed as MCP (Model Context Protocol) servers. Claude Science is MCP-native, and any MCP server connects, whether it fronts Benchling, an internal LIMS, a data warehouse, or a ticketing system. Skills can also wrap internal APIs, so that a lab's own tools become first-class in Claude Science.